**Comparing Tool Groups in the Grafana Cloud Plugin for Claude**

The Claude marketplace listing for the Grafana Cloud plugin presents its tools as a single alphabetical list of names. Sorting some of them by subject shows how the groups differ. The grouping below is drawn from the names themselves.

| Subject | Tools |
|---|---|
| Dashboards | `get_dashboard_by_uid`, `get_dashboard_panel_queries`, `get_dashboard_property`, `get_dashboard_summary`, `create_folder` |
| Annotations | `create_annotation`, `get_annotations`, `get_annotation_tags` |
| Other tools | `find_error_pattern_logs`, `find_slow_requests`, `ask_assistant`, `describe_infrastructure`, `describe_clickhouse_table`, `get_datasource`, `get_assertions`, `generate_deeplink` |

The dashboard group is the most uniform of the three. Four of its five names share the prefix `get_dashboard_`, and `create_folder` is the exception.

Annotations form a smaller set of three, with one `create_` tool and two `get_` tools. The singular and plural forms are easy to confuse: the tool is `create_annotation` in the singular but `get_annotations` in the plural.

The last group has the widest range of verbs. Two names begin with `find_`, one referring to error patterns in logs and the other to slow requests. Two begin with `describe_`, covering infrastructure and a ClickHouse table. Another two use `get_`, and `ask_assistant` and `generate_deeplink` are each the only listed tool with their prefix. Note that `get_assertions` and `get_annotations` are separate tools despite their similar spelling.